Oleksandr's Go agent works through long database migrations, calling tools turn after turn. The conversation keeps growing, and he had written his own code to shrink the history before sending it back to Claude.

Compaction is the feature to look at, and the Anthropic Go SDK gained support for it in two steps. Version 1.73.0 (2026-09-15) added the `compaction` parameter and signed compaction blocks, both in beta. Three days later, version 1.74.0 (2026-09-18) added a method to the SDK's tool runner:

```go
CompactBeforeNextTurn()
```

The minimum version depends on how Oleksandr drives the agent. If he builds requests himself and sets `compaction`, he needs 1.73.0 or later and should remember that the parameter and the signed blocks arrived as beta features. If his loop uses the tool runner and he wants to compact before the next turn, he needs 1.74.0 or later.